`/install-github-app`, the Claude Code command for quick setup of the Claude Code GitHub Action, works with the Claude API and with Claude subscriptions. People who use Amazon Bedrock, Google Cloud's Agent Platform, or Microsoft Foundry take a different route: the separate instructions for using Claude Code GitHub Actions with cloud providers.